**How large can an Inference hooks request body get?**

*We run Express behind nginx with default settings. I figured long chats get trimmed before they're sent.*

Nothing is trimmed. Inference hooks, available only to Claude Enterprise organizations, send transcripts to your AI security server untruncated. The model's context window keeps bodies under about 10 MB in practice, while the protocol permits up to 64 MiB.

Your defaults are far lower: nginx `client_max_body_size` is 1 MB and Express `express.json()` is 100 kB. Raise both limits. A body that your stack rejects is counted as a webhook failure, and if failure handling is set to **Allow the request**, that oversized prompt goes on to the model without inspection. Long conversations with large attachments are what produce these bodies.